**Elapsed-time display: append only**

The elapsed-time display shows Claude how long a task has been running, set against any limit that applies. On the Claude API it is appended after the newest user message. Earlier content is never rewritten to carry an updated time. Following this rule keeps the cached prefix, the unchanged opening portion of the request that prompt caching reuses, matching from one call to the next.